# Where credentials and MCP servers belong on a message thread

Credentials and MCP servers for a message thread (beta) in the Anthropic Go SDK should be set when the thread is created with `client.Beta.Messages.NewThread(...)`, not on individual calls, in two situations. One is using a tool runner from `thread.NewToolRunner(tools)`. The other is any chance of resuming a stopped turn by hand, which is done by calling `Send` with no messages.